**Q: If I ask the small-business plugin to rank my leads and also block time on my calendar for the calls, that's all handled by lead-triage, right?**

A: Only partly. In Anthropic's small-business plugin, the lead-triage skill is meant for requests to prioritize, score or rank leads, for the question "who should I call first," and for questions about the owner's pipeline. A request that wants the ranked leads turned into a call list with time blocked on the calendar routes to `/call-list` instead. That command runs lead-triage first to produce the ranking, and then it books the time. So your request would still use lead-triage's scoring, but `/call-list` is the entry point that handles the calendar blocks.